**Making sure the wine shop checks its shelves**

A wine shop's pairing assistant should look at current stock before it recommends a bottle. The developer's usual method, naming `check_stock` in `tool_choice`, returns a 400 because the Claude model he picked doesn't support forced tool use, meaning `tool_choice` of type `tool` or `any`.

On such a model, the Claude API approach is to steer. He sets `tool_choice` to `auto` and asks for the tool in a `user` message:

```json
{
  "tool_choice": {"type": "auto"},
  "messages": [
    {"role": "user", "content": "What goes with grilled lamb? Use the check_stock tool before you recommend a bottle."}
  ]
}
```

This fragment omits the model and tool definitions. Because the call is requested and not forced, one step remains: his code must check that Claude actually called `check_stock` before treating the recommendation as backed by stock data.